**`output_config.format` and who writes its `type` field**

`output_config.format` is where a Claude request carries the JSON schema for structured outputs, the feature that makes the response follow that schema. In the Ruby SDK, a raw-schema request spells out `type: "json_schema"` by hand beside the schema. The PHP and Rust SDKs have format constructors that can be called with only the schema.

```ruby
output_config: { format: { type: "json_schema", schema: schema } }
```

```php
outputConfig: OutputConfig::with(format: JSONOutputFormat::with(schema: $schema)),
```

```rust
let format = JsonOutputFormat::new(json!({
    "type": "object",
    "properties": { "city": { "type": "string" } },
    "required": ["city"],
    "additionalProperties": false,
}));
```

In the first two snippets, `schema` and `$schema` hold the schema as a hash and an associative array.